Before giving an answer, Claude could work through complex math, analyze data and iterate on different ideas by running JavaScript inside Claude.ai. Anthropic announced this in October 2024, linking it to the coding and data skills of Claude 3.5 Sonnet, and invited users to think of the feature as "a built-in code sandbox." The feature behind that description was the analysis tool.